**When to enforce a Claude Approvals policy**

Claude Approvals is a check on GitHub pull requests that reports who still has to approve. Its starter policies begin in observe mode, where the check title shows what the policy would decide. Enforce the policy once those observe-mode titles match what the repository's reviewers actually decide. After that switch, the **Claude Approvals** check can block a merge, and Claude can approve a pull request where the policy in `.claude/approvals.yml` allows it.